Nadia prepares workspaces for new team members. Her team's Claude Code configuration has hooks that get a project ready, and she wants them to run during provisioning. Her workaround has been to send Claude a throwaway prompt just so the hooks fire, then discard the answer.

No prompt is needed. The Claude Code CLI flag `--init-only` runs the Setup hooks and the `SessionStart` hooks, and then exits without beginning any conversation:

```bash
claude --init-only
```

This differs from `--init`, which runs the Setup hooks that have the `init` matcher ahead of a print-mode session, as in `claude -p --init "query"`. Since Nadia wants the preparation and nothing after it, she replaces her dummy prompt with `claude --init-only` in the provisioning script.